**Need a translation table for object names on a pre-0.16 install**

*Self-hosted Claude Managed Agents on Kubernetes, first installed at 0.15.0, `earlierNames: true` in the server values file. What do I substitute when a documented command names an object?*

Use the right-hand name:

| Object | Current name | Your name |
| --- | --- | --- |
| Server's Deployment and Service | `cma-server` | `cma-onprem` |
| Migration Job | `cma-server-migrate` | `cma-onprem-migrate` |
| Each environment's Job | `cma-server-environment-<name>` | `cma-onprem-environment-<name>` |
| Database password Secret | `cma-server-db` | `cma-onprem-db` |
| Inference provider credential Secret | `cma-server-upstream` | `cma-onprem-upstream` |
| Server API key and encryption key Secret | `cma-server-keys` | `cma-onprem-server` |

The last row is the exception to a plain prefix swap, since the suffix changes as well. The `cma-server` namespace and the `cma-server-image` image are unaffected by the setting.